A helper that exits on the first idle event had served a ski-resort trip planner well. Then the team turned on dynamic workflows for its Claude Managed Agents (beta) agent, and itineraries began shipping half-built after a user pressed pause.

Session status now follows the state of the workflow runs, the many-piece jobs that the agent starts. While a run is running, the session stays `running`. The only `session.status_idle` in that period has `requires_action`, sent when no thread is working and one waits on the client. A paused run does not keep the session `running`, so the session can go idle with that run still open and its work unfinished.

The helper needs to track runs from `workflow_run.created` to `workflow_run.status_ended`. It treats the work as done only at an idle with `stop_reason` `end_turn` and no run open, ignoring idles its own request caused.